`activity_types[].0: Input is not one of the permitted values.` shows the layout of a value validation error in the Claude Platform Compliance API. The parameter name comes first (`activity_types[]`), then, because this is an array parameter, the position of the failing element (`0`), and finally the constraint that failed. Here the value is not a supported activity type. The response is a 400 with type `invalid_request_error`, and the fix is to correct the named parameter and resend.